A theater's ticketing plugin runs inside a host application whose startup flags the plugin author can't change. Its calls to Claude still have to leave through a particular gateway machine on port 8080.

With the Anthropic Java SDK, the client follows the JVM's proxy settings by default, but a proxy can also be set in code. The author passes the builder's `proxy()` method a `java.net.Proxy` that holds the hostname and port:

```java
import com.anthropic.client.AnthropicClient;
import com.anthropic.client.okhttp.AnthropicOkHttpClient;
import java.net.InetSocketAddress;
import java.net.Proxy;

AnthropicClient client = AnthropicOkHttpClient.builder()
    .fromEnv()
    .proxy(new Proxy(Proxy.Type.HTTP, new InetSocketAddress("proxy.example.com", 8080)))
    .build();
```

The type name can mislead: `Proxy.Type.HTTP` carries HTTPS requests too, so it is the right choice here. Should the gateway ask for a password, `proxy()` alone isn't enough, and the author also calls `proxyAuthenticator()` on the same builder.